A student who is cramming for an exam, or fitting in a quick review between classes, can have flashcards generated and go through them inside Claude. For different study modes, the same student can open the full set in Quizlet. Both options come from the Quizlet plugin, whose Claude marketplace listing says it will "Instantly generate flashcards to review within Claude".